**Making repeated Claude requests cheaper and faster**

An application that sends Claude the same long content many times would otherwise have that content processed again on every request. Claude can instead store the work it did the first time and reuse it when the content comes back in a follow-up request, which lowers both the price and the execution time of that request. The feature that does this is called prompt caching. Its benefits apply only to requests that actually use cached content, so a prompt sent a single time gains nothing from it.